Ski season is over, and a resort's developer wants the agent that writes a daily snow report to go quiet until winter. She removed `roles/claude.user` from the identity that set up the schedule, yet a new report arrives each morning.

The schedule is a Managed Agents deployment on Claude Models on Google Cloud (Anthropic managed), the Anthropic-operated Claude API reached through a Google Cloud project. On this platform, access is checked when a deployment is created, and the deployment doesn't re-check its creator's access on each scheduled run. Removing the role had no effect on it. To stop the deployment, she pauses or archives it. If a session is running at that moment and should end too, she sends it a `user.interrupt` event by itself, because revoking access doesn't stop a running session either.